"404 Meeting not found" has its own row in the common-fixes table of the partner-built Zoom plugin (anthropics/knowledge-work-plugins). For this Zoom REST API error, the table says to check UUID encoding and to double-encode meeting UUIDs that start with `/`. Double-encoding means applying `encodeURIComponent` twice, as in the plugin's example:

```javascript
// UUID starts with / or contains // → double-encode
const uuid = '/xyzAbC123==';
const encoded = encodeURIComponent(encodeURIComponent(uuid));
fetch(`https://api.zoom.us/v2/meetings/${encoded}`, { headers });
```